Read AI, the AI meeting notetaker that connects to Claude, is described in its Claude marketplace listing as built consent-first. The listing supports this with two statements. Participants are notified when meetings are captured, and the handling of meeting data is governed by enterprise-grade privacy, security and compliance controls, for which the listing cites SOC 2 Type II.